**I've been mapping MCP results into `tool_result` content myself. Still necessary in Go?**

Drop that code if you use the beta tool runner. Anthropic's Go SDK turns an MCP server's tools into runner tools, so neither their schemas nor their results should be converted by hand.

The function is `mcp.NewBetaTool(mcpTool, session)`, from `github.com/anthropics/anthropic-sdk-go/v2/mcp` (run `go get` on that path first). It handles one tool per call and returns an `anthropic.BetaTool` plus an error. Range over `session.Tools(ctx, nil)` to get the tools from your open MCP session:

```go
var tools []anthropic.BetaTool
for mcpTool, err := range session.Tools(ctx, nil) {
    if err != nil { log.Fatal(err) }
    tool, err := mcp.NewBetaTool(mcpTool, session)
    if err != nil { log.Fatal(err) }
    tools = append(tools, tool)
}
```

Both errors get checked: one from listing, one from converting. Keep `session` open until the runner is done.